Editing groups and their members, reading custom roles, working with spend limits and querying the Claude Enterprise Analytics API are the Enterprise-only operations of a Claude Enterprise (claude.ai) organization. Such organizations also have members, invites and the beta usage and cost analytics. In current SDK releases, all of it is reached through `client.beta.organization`. A single kind of credential serves every one of these calls: a key with the matching scopes (`read:members` for custom-role reads, for example) that the primary owner creates in claude.ai.